**On my Linux box Claude Code said `Voice mode needs SoX to record`. I figured installing it would be enough, but in a container I now see `Voice mode needs a microphone, and SoX couldn't open one`. Is the install broken?**

The install is fine. The first message asks for SoX, an audio tool Claude Code can record with on Linux, and the message itself includes the command to run, for example:

```bash
sudo apt-get install sox
```

The second message appears when SoX is present but the host has no audio capture device, which is typical of a container or a headless server. To use voice dictation, run Claude Code on a machine that has a microphone.